Before mirroring images into its private registry, a cold-storage warehouse operator wants a plain go or no-go answer about the software that will connect claude.ai to its temperature-log MCP server.

The verification script for a Claude Enterprise MCP tunnel release gives one. It runs in bash or zsh with cosign 3 or later, using digests from the MCP tunnel releases page:

```bash
(
  set -- \
    --certificate-identity-regexp '^https://github\.com/anthropics/(mcp-gateway|tunnel)/\.github/workflows/publish\.yml@refs/heads/main$' \
    --certificate-oidc-issuer https://token.actions.githubusercontent.com
  for REF in \
    us-docker.pkg.dev/anthropic-public-registry/charts/tunnel@<chart-digest> \
    us-docker.pkg.dev/anthropic-public-registry/images/tunnel-gateway@<gateway-digest> \
    us-docker.pkg.dev/anthropic-public-registry/images/tunnel-client@<client-digest>
  do
    cosign verify "$@" "$REF" > /dev/null &&
      cosign verify-attestation --type slsaprovenance1 "$@" "$REF" > /dev/null &&
      echo "Verified $REF" || exit 1
  done
)
```

A `Verified` line appears only after both the signature check and the provenance check pass for that reference, and the loop exits at the first failure. With three lines, the engineer can copy the release to the private registry and deploy by those digests. With fewer than three, the release must not be deployed.